Two steps of securing a codebase with models are usually a one-time investment, and four recur. The recurring cycle is discover, verify, triage and patch. The investment that powers it is a threat model, which defines what counts as a vulnerability, and a sandbox, which isolates agents and proves exploits; both need another look when the underlying system changes. This split is how Anthropic structures its find-and-fix loop in the May 2026 guide "Using LLMs to secure source code".